# How to Add a Cache Breakpoint to a Claude API Request

Prompt caching lets Claude reuse processing work from an earlier request. As the Claude Academy course "Building with the Claude API" explains, message processing is not cached by itself; you add a cache breakpoint by hand to a particular block.

**Step 1: Switch from shorthand to longhand.** The shorthand message form passes content as a plain string, which leaves nowhere to put a caching setting. Shown as JSON:

```json
{"role": "user", "content": "Hi there!"}
```

**Step 2: Write an explicit text block and add `cache_control`.** Set the field to `{"type": "ephemeral"}`. That field is the breakpoint.

```json
{
  "role": "user",
  "content": [
    {
      "type": "text",
      "text": "<your long prompt>",
      "cache_control": {"type": "ephemeral"}
    }
  ]
}
```

**Step 3: Consider other kinds of blocks.** Text blocks are only one option. A breakpoint can also go on:

- a system prompt
- a tool definition
- an image block
- a tool use or tool result block

**Step 4: Look at your system prompt and tools first.** These two parts seldom change from one request to the next, which makes them excellent candidates, and they are frequently where caching pays off most. To cache both, put `cache_control` with `{"type": "ephemeral"}` on the last tool definition and again on the system prompt block.